Subagents are additional agents to which a model passes parts of its work, and Claude Opus 5 delegates to them more readily than prior models did. Delegation pays off for sizeable tracks of work that are genuinely independent of each other. Applied to small tasks, it multiplies cost and time. A harness that supports subagents has two controls available: explicit guidance on which scenarios warrant delegation, or deterministic caps on how many agents can be launched.